**Q: Order of steps in TRES onboarding?**

The tres-onboarding skill in the TRES Finance plugin for Claude Code runs 8 steps, in this order:

1. Upload wallets
2. Data collection (commit)
3. Validate balances
4. Reconciliation
5. Cost basis
6. Export unidentified addresses
7. Import contacts
8. Rollup rules

Wallets go in first, and the commit then pulls on-chain data for them. Balance validation and reconciliation follow, then cost basis calculation. The last three steps export unknown external addresses, bring the labeled ones back into TRES as contacts, and set up transaction aggregation for high-volume wallets.